**Q: I already have a personal Claude account. Can I use it for Claude for Government at work, or use my agency login on claude.ai?**

Neither direction works. A personal Claude account cannot sign in to Claude for Government, and a Claude for Government account cannot sign in to `claude.ai`.

For an administrator, this means there is no shared sign-in surface to restrict between the two. Claude for Government sign-in happens in the user's default browser and involves the agency's service hostname, a separate Claude for Government sign-in host, and the agency's identity provider. None of the hosts used for sign-in are under `claude.ai` or `anthropic.com`.